A 401 Unauthorized response from the Compliance API has three possible causes: the key is not recognized, it has been deactivated, or it has expired. None of them is a reason to retry straight away. Re-enable the key or replace it, and only then resend the request. A missing scope or the wrong key type is a separate problem, which is reported as 403 Forbidden.